Claude Code v2.1.321 and later make a second attempt to read a macOS managed preferences profile when the first read times out, and they name the cause of the failure. On earlier versions, a timeout on a valid profile could surface less clearly, as `plutil did not finish converting it` on the `Detail:` line of the `Unable to read managed policy settings.` error. Anyone seeing that wording on an older version should update to v2.1.321 or newer.